**Decision Guide: Why MCP Chose Client ID Metadata Documents Over Four Alternatives**

When a Model Context Protocol (MCP) client and server have no prior relationship, the server's authorization server still needs a way to identify the client. SEP-991 (created 2025-07-07, status Final) answered with OAuth Client ID Metadata Documents, in which the client's identifier is an HTTPS URL that serves JSON metadata. If you are weighing a different design, the proposal records why it passed over each of these options.

| Alternative | Reason SEP-991 set it aside |
| - | - |
| Enhanced Dynamic Client Registration (DCR) with software statements | It is more complex and requires JWKS hosting and JWT signing. |
| Mandatory pre-registration | It gives developers and users a poor experience in MCP's distributed ecosystem. |
| Mutual TLS | It requires trusting a client certificate authority, which is impractical in an open ecosystem. |
| Status quo | It continues the pain points that server implementers face. |

Two further arguments bear on the choice. First, metadata documents offer a single mechanism that serves both a server open to any client and a server that restricts which clients can be used. The alternatives make clients and servers implement different mechanisms for the open case and the protected case. Second, the proposal calls metadata documents a strict improvement over DCR for the most common open-ecosystem use case, and it notes that the design can be extended in the future to better support OS-level attestations and `jwks_uri` values.

One exception applies: where client and server already have a relationship, SEP-991 says pre-registration remains the optimal solution. Because the proposal is preserved as accepted, check the current MCP specification and its changelog for requirements that apply today.